A traveler needs a quote for specific dates, a day-by-day plan and a booking for the planned nights. A supplier needs a weekly view of occupancy and a way to stage a rate change for a date window, then apply it from a preview card. The first set of jobs belongs to the storefront and the second to the merchant portal of ACME Travel, the travel demo in Anthropic's anthropics/commerce-agents repository.